**Setting `anthropic-user-profile-id` as a custom header in coding agents**

In Claude Code and the Claude Agent SDK, `anthropic-user-profile-id` is added as a custom header. Its value is the `uprof_` ID of a user profile, the record that lets Anthropic tell one end customer's traffic apart from the rest of your organization's.

```text
anthropic-user-profile-id: uprof_011CZkZCu8hGbp5mYRQgUmz9
```

The header is scoped to the whole process, so every request that process makes names the same customer. Run a separate process for each end customer. Amazon Bedrock is the exception: there, contact your account team rather than using a custom header.